**Briefing: what Claude can act on through the LetsBot connector**

*What it is.* The LetsBot connector is an integration that links Claude to a user's account on LetsBot, a WhatsApp Business management platform. It gives Claude tools, which are named actions on that account.

*Data covered.* Claude can read and act on the user's own contacts, conversations, messages, labels, bot settings and campaigns in LetsBot. It can also turn that data into reports.

*Outbound messages.* Ten tools send messages, one for each kind of content. Written text goes through `send_text_message`. Media and attachments have `send_image`, `send_video`, `send_audio` and `send_file`. A place is shared with `send_location` and a person's details with `send_contact_card`. The remaining three are `send_template`, `send_buttons` and `send_list`, named for templates, buttons and lists.

*Contact organization.* Five tools arrange contacts instead of messaging them. Three are named for an action on a contact: `pin_contact`, `archive_contact` and `block_contact`. Two are named for an assignment: `assign_label` and `assign_moderator`.

*How the tools relate to the data.* The ten sending tools work with messages, one of the six kinds of LetsBot data that the connector covers. The organizing tools work with contacts, and `assign_label` also involves labels. A user who wants to send a customer a file and then label that contact is asking for two separate tools, `send_file` from the first group and `assign_label` from the second.